`stream.each` iterates over the events of a streamed response in the Claude API Ruby SDK. On a new stream created by `client.messages.stream` with `tools:`, it yields the raw events plus helper events. Since the block receives more than one kind of event, code picks out the ones it wants by class, as this loop does with `Anthropic::Streaming::InputJsonEvent`, which carries fragments of tool input:

```ruby
stream.each do |event|
  print(event.partial_json) if event.is_a?(Anthropic::Streaming::InputJsonEvent)
end
```